At a staff meeting, a veteran teacher asks whether the new AI platform is a first step toward cutting teachers out of the classroom.

The platform is MagicSchool, an AI copilot for educators and students powered by Claude, and its stated position answers her question. According to Anthropic's case study, MagicSchool is committed to "human-in-the-loop" AI assistance, in which the AI assists and the teacher stays involved. The platform handles administrative tasks, which frees educators to focus on meaningful student interactions.

Founder Adeel Khan puts the division of roles this way: "AI will never replace a teacher. It's the teacher's expertise that makes a difference, and AI is the assistant." The case study says this commitment is reflected in tools such as MagicSchool's spiral review tool for math problems and its writing feedback tool for students.